**Q: Do nearby recommendations and health questions need permissions in Claude for Android?**

Both do. For Location and Maps, permission is required when Claude needs to access your location, as with "What restaurants are near me?" Members of Team or Enterprise plans can't access the location tool at this time.

Health Connect, Android's central platform for health and fitness data, also requires permission. Claude requests access to specific health data categories when it needs them, and you choose which data types to share. Health features are in beta on Pro, Max and Ultra plans only, require Android 14 or later, and are limited to users in the US.